Step 8 of Task 2 (Financial Modeling) in the initiating-coverage skill directs Claude to build a Scenarios tab. The tab holds three scenarios with different assumptions, named Bull, Base and Bear. It has three parts: a scenario assumptions table, a scenario output table, and a documented rationale for each case. The skill comes from the equity-research plugin in Anthropic's anthropics/financial-services GitHub repository, where Scenarios is listed among the six essential tabs of the Excel model.